**Asserting that a Claude Code mod drew an element**

To confirm that a mod's pane shows a count line whatever the number is, a test can match a `Text` element against the regular expression `/^Count: \d+$/`. An exact string such as `'Count: 2'` also works, and so does a lookup like `{ key: 'more' }`. A hit gives the first match in the shape `{ type, props, children }`, while a miss gives `undefined`, which `toBeDefined` rejects. The lookup method is `find`, on the handle (`ui` in this TypeScript) that `$.ui.mount` returns.

```typescript
const line = await ui.find({ type: 'Text', text: /^Count: \d+$/ })
expect(line).toBeDefined()
```